A consultant who helps small firms set up their business software has started to wonder whether his clients will remain users of finished products or begin making things of their own. He looks for a software vendor that has talked about this change among its customers.

Ryu Yokoji, Co-Founder and CAIO of freee, took it up in his Code with Claude session, where one of the topics was the shift of customers becoming builders. It was covered together with a second subject that matters to the consultant's clients: the guardrails that let AI fully run core operations like accounting and payroll. The session also dealt with the design philosophy behind freee-mcp, which freee released as official open-source software.